**`Change how you reach <host>’s jump host` in Claude Desktop**

`Change how you reach <host>’s jump host` calls for an edit to `ProxyCommand` in your computer's `~/.ssh/config`. The same edit applies when a jump host (an intermediate machine) that you reach through a `ProxyCommand` asks for a password or code. One option replaces the `ProxyCommand` line with:

```text
ProxyJump <jump host>
```

The other keeps `ProxyCommand` and writes its command as:

```text
ssh -W %h:%p <jump host>
```

In that form, use `ssh` and not its absolute path, and move any other option, such as `-i` or `-o`, into the jump host's own `Host` entry.